**Q: PM here, no front-end skills. Our mockups never match what engineering ships. Is Claude Design usable for someone who can't touch markup?**

It is. Claude Design takes a written brief, sketch or reference screenshot and gives you a working UI prototype with no code on your part. To change layout, copy or interactions, you work on the canvas, leave a comment or simply ask, and you never edit markup. If you are still exploring directions, it can generate several variations quickly so you can compare them. For the mismatch you describe, have the prototype use your team's design system, so that what you hand off lines up with what engineering will build.